**Tokens with `/v2.0` in the issuer and no `upn` claim**

Access tokens whose `iss` claim ends in `/v2.0`, whose `aud` claim holds the API app's Application (client) ID, and which lack `upn` by default are what a Claude connector's MCP server receives after its Microsoft Entra API registration moves to v2.0 tokens. The move is hard to undo: with the MCP server URL registered, the app can't go back to v1.0 unless a tenant administrator grants an exemption from Microsoft's identifier URI restrictions. The manifest setting behind the switch is `requestedAccessTokenVersion` with the value `2`.